The Filevine API Connector for Claude lists eight tools whose names refer to contacts. Two carry the plain resource name: `get_fv_app_Contacts` and `get_fv_app_Contacts_2`. The other six add a suffix: `get_fv_app_Contacts_Countries`, `get_fv_app_Contacts_PrimaryLanguages`, `get_fv_app_Contacts_addresses`, `get_fv_app_Contacts_emailaddresses`, `get_fv_app_Contacts_phones` and `get_fv_app_Contacts_projects`. All eight appear in the tool list on the Filevine plugin page in the Claude marketplace.